**A colleague sent me a link to the EFS application. Is that the entry point on every platform?**

No. The way into the Enterprise Frontier Safeguards (EFS, in beta) application depends on your platform.

- **Claude Platform:** open https://portal.anthropic.com/programs/efs-application, sign in with your Console account (select **Company or organization** if you create one), and select the organization that applies.
- **Claude Platform on AWS and Claude Models on Google Cloud (Anthropic managed):** you can sign in only from the Console. On the Grants or Programs page (https://platform.claude.com/settings/grants), click **Open Verification Portal**, sign in, and click **Apply** on the **Enterprise Frontier Safeguards** card.

Either way, click **Start application** next. On Amazon Bedrock, access comes through AWS, and on Claude Models on Google Cloud (Google managed), through your Anthropic account team.